Lucía is a freelance developer quoting a job for a bookshop that wants a shopping assistant. To price the work she needs to know how much integration code the shop's systems will require.

On the reference shopping agent in anthropics/commerce-agents, the integration is the abstract class `StorefrontBackend` in `shopping_agent/backend.py`, the one class through which the agent reaches a store's systems. It has 11 abstract methods that Lucía must implement: two for the catalog, four for the cart, one for preferences, two for orders, one for policies and one for fulfillment. Three further methods come with defaults: `get_account_context`, `get_disclosure` and `checkout_handoff`. Her estimate can count 11 required implementations, with the cart as the largest group, and treat the three defaulted methods as work only where the bookshop wants something other than the default.